**Claude Sonnet 4.5 fails in one service and works in another**

*Weird one. Our app on the Claude API can't reach Claude Sonnet 4.5, yet the data team's Amazon Bedrock job runs on it happily. Is something broken on our side?*

Both results fit the model's lifecycle. Claude Sonnet 4.5 was retired on November 30, 2026 on Anthropic-operated platforms, the Claude API among them, so your app's requests fail. Amazon Bedrock is partner-operated and keeps its own schedule, and on `bedrock-runtime` the model remained available with deprecated status: functional, but no longer recommended. Deprecated models are likely to be less reliable than active ones, so the data team should check the Amazon Bedrock (`bedrock-runtime`) model table for its dates. The recommended replacement is `claude-sonnet-5-6`.